At a language school, a course administrator wants a list of one teacher's recorded Zoom lessons between two dates, with file sizes and download links.

The GraphQL reference in the Zoom plugin, a partner-built plugin in Anthropic's knowledge-work-plugins repository, has an example for the beta Zoom GraphQL API that fits. It nests `recordings(from: $from, to: $to, first: 50)` under `user(id: $userId)`, and declares both `$from` and `$to` as type `DateTime!`:

```graphql
query GetRecordings($userId: ID!, $from: DateTime!, $to: DateTime!) {
  user(id: $userId) {
    recordings(from: $from, to: $to, first: 50) {
      edges {
        node {
          id
          topic
          startTime
          duration
          totalSize
          recordingFiles {
            id
            fileType
            fileSize
            downloadUrl
          }
        }
      }
    }
  }
}
```

Each recording node carries a `totalSize` and a `recordingFiles` field, whose entries have `id`, `fileType`, `fileSize` and `downloadUrl`. The administrator supplies the teacher's user ID and the two dates as variables, then reads the links from `downloadUrl`.